**Research agents usually need no advisor prompt**

A developer building a research pipeline on the Claude API can typically let the executor model consult a stronger advisor model without writing any instructions about when to do so. Guidance to consult early in complex work, and again on running into trouble, is already supplied. It comes from the description built into the advisor tool, a beta feature added to `tools` with type `advisor_20260301` under the header `advisor-tool-2026-03-01`.